**Picking pilot repos for self-hosted Claude Managed Agents. What disqualifies one?**

Screen the candidates against four limits of the server's Git support:

- **SSH:** The server doesn't support it, so a repository reachable only over SSH is out.
- **Git LFS:** It isn't supported either.
- **Redirects:** The server refuses them. A URL that depends on one, as the old address of a renamed repository does, fails, so use the current URL.
- **URL shape:** The URL needs one owner and one repository name. A repository in a GitLab subgroup can't be used for that reason.

The repository's host also has to be listed in `git.allowed_hostnames`.